**Q: Does the HIPAA configuration disable web search in Cowork automatically?**

No. Web search in Cowork in Claude Desktop follows your organization's web search setting, and applying the HIPAA configuration (an organization setting on Claude Enterprise plans) leaves that setting as it was. If web search was on before, it stays on.

To turn it off for everyone, ask an Owner to go to **Organization settings > Capabilities** and switch off the **Web search** toggle under **Data sources**. That toggle covers the whole organization, in chat as well as Cowork. For a narrower change that covers Cowork and the Code tab on managed computers, an administrator can add the `disabledBuiltinTools` key to the Claude Desktop policy.